The Revnu connector, which links Claude to the Revnu AI growth agent, lists 24 tools in the Claude marketplace. Seven of them concern the agent and the account: `ask_revnu`, `agent_message_status`, `agent_status`, `agent_thread`, `whoami`, `customer_sync` and `results_get`. The other 17 have names that refer to leads, the blocklist, workflows and review.